**sorbet and steep in the Anthropic SDK for Ruby**

sorbet and steep are the two separate type checkers supported by the Anthropic SDK for Ruby, whose code is in the GitHub repository anthropics/anthropic-sdk-ruby. Each is responsible for one kind of file: sorbet is used for verifying `*.rbi` files, and steep is used for verifying `*.rbs` files. Contributors run the type checkers together with the linters through `./scripts/lint`.